**Counting web search requests in analytics data**

How many web search requests were made is reported as a numeric value in the Claude API's beta Analytics API. The count is carried in a field called `web_search_requests`, typed as `number`. Anyone looking for that figure in the beta organization Analytics types will find the field on the object `BetaAnalyticsServerToolUse`.